Yuki's tool for browsing a warehouse's order history pulls every record at once, and the history keeps growing. The best practices reference in the mcp-builder skill, from Anthropic's anthropics/skills repository, sets rules for MCP tools that list resources. They should always respect the `limit` parameter, page through results with `offset` or a cursor, and never load all results into memory, which matters especially for large datasets. A default of 20-50 items is typical. Each response should carry pagination metadata: `has_more`, `next_offset` or `next_cursor`, and `total_count`. The reference's example response returns the first 20 of 150 items and labels the overall count `total`:

```json
{
  "total": 150,
  "count": 20,
  "offset": 0,
  "items": [...],
  "has_more": true,
  "next_offset": 20
}
```